While reviewing a pull request, a backend engineer finds a request that gives Claude control of a desktop. The entry in the tools list has no name, and the usual beta header is missing. She suspects two bugs.

Both are correct if the request uses `computer_toolset_20260801`, which the README of the Anthropic Computer Use Demo (anthropics/claude-quickstarts) describes as the most recent shape of Anthropic's computer use tool. It declares the computer tool as a toolset: a single nameless entry in `tools[]` that declares one member tool per computer action, such as `left_click` or `screenshot`. The toolset requires no `anthropic-beta` header. Her suspicion comes from earlier dated versions, which have a single tool called `computer` and their respective beta headers. She should still confirm that the chosen model supports the toolset.